CMEK, short for customer-managed encryption key, is one explanation for a `403` with no error code from the Claude Tag API (beta, Claude Enterprise only). If your organization uses CMEK, any request touching a Claude Tag Bundle's repositories, plugins, credentials, or domain entries can be refused this way. Reads are affected as well as changes. Your Anthropic account team can tell you which restrictions on Bundle changes apply to your organization.